The transparency log (beta) and the Compliance API Activity Feed receive an Access Transparency event in a set order. The event is appended to the log once it is eligible to be served, and the feed serves it afterward. Two things follow. The log never discloses an event early, and an entry may exist in the log for a short while before the feed shows its event, which is not a discrepancy. On the feed, events appear within 2 business days of the access.